On-call staff at an event-planning platform need a short checklist. Now and then the itinerary writer stops working for a single agency that pays for its own Claude usage, while every other agency is unaffected.

The platform uses Linked billing, a beta feature of Claude Platform OAuth on the Claude API. The Claude API refuses a request when Anthropic can't bill the customer for it, and the usual causes make up the checklist:

1. **A limit was reached.** The agency hit the spend cap it set for the app, or its organization hit its monthly spend limit.
2. **No usable credit.** Nothing on the agency's account can pay for the request.
3. **The connection ended.** The connection is the tie between the agency's Claude organization and its user profile, the developer's record for that customer.

The platform isn't billed in the agency's place, but can resend the request as one it pays for.